**Q: Mechanically, how does the effort setting in Claude Code change anything if the weights are frozen?**

The effort level travels in the request, right alongside your prompt, as one more input. Lydia Hallie's July 7, 2026 article explains that the model was trained on how to behave at each effort level, and that learned behavior is baked into its frozen weights. Effort is considered on every turn, and it sets how thorough and certain Claude needs to be before it considers the task done. In the article's illustration of one prompt at two effort levels, the high-effort path generates roughly 7x more tokens to reach a higher-confidence answer.